Gabriel's client reconnects whenever its feed of server updates goes quiet and closes. That helps on flaky hotel Wi-Fi, but it also hammers servers that ended the feed on purpose. He needs a way to tell the two cases apart.

With `subscriptions/listen` in the Model Context Protocol (MCP), version 2026-07-28, the signal is the JSON-RPC response to that long-lived request. A server that ends a subscription on its own initiative SHOULD send a completion result, with `"resultType": "complete"`, before closing the stream. A client that receives this response knows the subscription closed cleanly. A transport that closes without it indicates an unexpected disconnect, which the client MAY treat as a trigger to reconnect.

Gabriel records whether a response with the request's `id` arrived. His client reconnects only when the transport closed without one.